Immutable tags in a registry you control stand in for digest pinning when an older Argo CD deploys a Claude Enterprise MCP tunnel. Copy the chart that you verified to such a registry, and reference its exact version. This workaround applies before Argo CD 3.1, where the Application's source has a `chart` field that takes a version and nothing else. From 3.1 on, an `oci://` source holds the digest in `targetRevision`.